Phase 7 of the S&P Global plugin's `earnings-preview-single` skill generates the HTML report, and it opens with a blocking prerequisite. Before writing any HTML, Claude must read all 11 intermediate files: the ten data files plus `calculations.csv`. Each `cat` command runs as its own bash tool call, with none combined and none skipped, so that every file's contents are individually loaded and visible in the conversation. The last of the 11 calls is:

```bash
cat /tmp/earnings-preview/calculations.csv
```